A Claude model under pressure to finish may produce weaker work, and a task that is cut off produces no answer at all. Both losses can follow from bounding slow tasks on the Claude API, the first from that pressure and the second from every firing of an enforced stop such as `max_tokens`, a call cap or a task timeout. Running the eval reveals them, which is why no limit on tokens, calls or seconds goes unchecked.